Purchased credits take over when the monthly API credits included with a Claude Max, Ultra, or Team plan run out. If the linked Claude Console organization has a purchased balance, its requests continue and draw on that balance. Auto-reload, a setting on the Console Billing page, adds credits to the purchased balance when it is turned on.